# Worked example: from a quickstart template to an evaluated Managed Agent app

A developer's project imports `@anthropic-ai/sdk`, and she wants it backed by a Managed Agent. Because of that import, Claude in Claude Code activates the bundled `/claude-api` skill automatically (an `anthropic` import does the same), loading Claude API and Managed Agents reference material for the project's language. She starts each workflow by typing a subcommand after the skill name at the Claude Code prompt. Her installation is v2.1.304, recent enough for every step here.

**Create the agent.** She builds one of the Console's quickstart templates:

```text
/claude-api managed-agents-onboard deep-researcher
```

Had she given a single word that isn't a template name, Claude would have listed the valid names. Passing a URL instead, as `managed-agents-onboard <url>`, builds the Managed Agent that the page describes. Both argument forms need v2.1.290 or later. With no argument, the subcommand walks through creating a new Managed Agent, a form that predates v2.1.221.

**Check its settings.** With the `ant` CLI available, which this step requires, she runs:

```text
/claude-api managed-agents-secure <agent-id>
```

This subcommand (v2.1.304 or later) reads the settings of one Managed Agent and reports where they match the Secure your Managed Agents deployment guide and where they differ from it. The agent ID argument is optional in the syntax `managed-agents-secure [<agent-id>]`.

**Measure, then improve.** Two subcommands from v2.1.259 or later finish the job:

```text
/claude-api build-eval
/claude-api hillclimb
```

`build-eval` produces an eval set for her Claude-powered app. `hillclimb` improves the app iteratively against an existing eval, so she runs it second.